**Q: Our incident channel is noisy already. If we turn on the On-Call Kit's weather report, what makes it post?**

Only a defined event does. The optional `weather` skill in Anthropic's On-Call Kit writes its full status report to one linkable page, and the Slack channel gets a post when a new incident appears, trunk is blocked or cleared, a health tier is crossed, an incident's status, severity or ETA changes, or a staleness check-in fires. The kit describes silence as the common case: a handful of posts a day in bad weather, near zero when it's sunny.

There are four weather moods: sunny (merge freely), partly cloudy (some drag, still moving), overcast (expect delays) and stormy (hold and read the report).